The Pliant connector for Claude offers transaction and accounting tools for Pliant, a corporate card and spend management platform. They include `attach_receipt`, `code_transaction`, `create_accounting_dimension` and `delete_accounting_dimension`. It also lists custom-field tools: `create_custom_field`, `create_custom_field_option`, `deactivate_custom_field`, `deactivate_custom_field_option`, `delete_custom_field` and `delete_custom_field_option`. Pliant's marketplace listing says that changes require the user's approval.